**Is interleaved thinking needed to get notes before tool calls?**

No. A developer building on Claude Fable 5.2 does not have to use interleaved thinking to receive Claude's notes between tool calls, and using it does not make those notes go away. A single Claude API response may hold interleaved thinking together with the notes, so a parser should expect the mix. The notes are progress updates, a beta feature in which each note is its own `thinking` block.